A math teacher whose state is known gets that state's own standard, with code and wording reproduced verbatim, whenever the Learning Commons Knowledge Graph returns a state-specific one. Claude requests it by passing `jurisdiction="<state>"` alongside `academicSubject="Mathematics"` when resolving the standard. Only when the state is neither known nor inferrable does the CCSS fallback chain in math.md R3 come into play. These are the rules of `k12-lesson-differentiation`, the lesson-tiering skill in the GitHub repository anthropics/k12-teacher-skills.